**`.url`, `.mountPath` and `.authorizationToken`**

These three methods belong to `BetaManagedAgentsGitHubRepositoryResourceParams.builder()`, which the Anthropic Java SDK uses to describe a GitHub repository mounted into a beta Claude Managed Agents session.

- `.url(...)` takes the repository URL, such as `"https://github.com/org/repo"`.
- `.mountPath(...)` takes the path where the repository is mounted, such as `"/workspace/repo"`.
- `.authorizationToken(...)` takes a GitHub token, shown here by the placeholder `"ghp_your_github_token"`.

```java
BetaManagedAgentsGitHubRepositoryResourceParams.builder()
    .url("https://github.com/org/repo")
    .mountPath("/workspace/repo")
    .authorizationToken("ghp_your_github_token")
    .build()
```